**Limiting the damage from unexpected agent behavior**

How much harm can an agent cause with a third-party service if it acts in a way nobody planned? In Claude Managed Agents, which is in beta, its reach through a credential equals the permissions of that credential, since every action the key permits is open to the agent. Extra permissions widen what can go wrong. The recommended practice is minimal scoping: put into the vault (the credential store) a key that grants only what the task requires.